**Am I right that Jira Cloud's `/version` and `/versions` project endpoints are two different calls, and only one of them pages?**

That's correct. The Jira Cloud REST API has two ways to list a project's versions, and their paths differ by one letter:

```
GET /rest/api/3/project/{keyOrId}/versions
GET /rest/api/3/project/{keyOrId}/version
```

The plural form, `versions`, returns every version at once with no paging. The Jira API reference in the jira-api skill of Anthropic's claude-tag-plugins repository marks it as suited to small lists. The singular form, `version`, is the paged version list. A project with only a handful of versions can use the plural call, and the singular call is there when results should arrive in pages.